**HTTPS requirement of the Zoom Cobrowse SDK**

The Zoom Cobrowse SDK does not load on HTTP sites, so production deployments must be served over HTTPS. Development has two options in the `zoom-cobrowse-sdk` skill, which belongs to the partner-built Zoom plugin in anthropics/knowledge-work-plugins. The first is a loopback host for local HTTP testing. The second, if required, is a local HTTPS endpoint that uses a trusted or self-signed certificate.